**I assumed Moody's delivers its AI-ready data through MCP servers. Is that so, and where does Anthropic come in?**

You have it right, though MCP is one of two channels. Moody's said it enriches its GenAI-ready data offerings via a semantic layer and delivers the data through Model Context Protocol (MCP) servers and Smart APIs. On Anthropic's role, Moody's said the partnership makes its data estate, including ratings, research, and public and private company information, accessible "directly where our customers are innovating." Moody's made these statements on Anthropic's Claude for financial services page, framing them as part of supporting customers in their AI evolution.